**How to create and register your own encryption key for Enterprise Frontier Safeguards on Google Cloud**

This procedure is for platforms, meaning companies that serve Claude to their own end customers from a Google Cloud project, using Enterprise Frontier Safeguards (EFS). EFS is in beta (Google Cloud calls it Preview) and stores retained prompts and responses in your own Cloud Storage bucket. Supplying your own Cloud KMS key is optional.

**1. Create the key ring and key.** Pick a `LOCATION` that fits your data residency rules. A single key can cover several EFS regions.

```bash
gcloud kms keyrings create KEY_RING \
  --project=KEY_PROJECT_ID --location=LOCATION

gcloud kms keys create KEY \
  --project=KEY_PROJECT_ID --keyring=KEY_RING --location=LOCATION \
  --purpose=encryption --protection-level=hsm
```

**2. Let the EFS key service use it.** The service needs two roles. These commands cover the `us` region. Rerun both for every other region the key serves, replacing `ar-us` with `ar-eu` or `ar-global`.

```bash
gcloud kms keys add-iam-policy-binding KEY \
  --project=KEY_PROJECT_ID --keyring=KEY_RING --location=LOCATION \
  --member=serviceAccount:cmek-service@pinnacle-antfort-ar-us.iam.gserviceaccount.com \
  --role=roles/cloudkms.cryptoKeyEncrypterDecrypter

gcloud kms keys add-iam-policy-binding KEY \
  --project=KEY_PROJECT_ID --keyring=KEY_RING --location=LOCATION \
  --member=serviceAccount:cmek-service@pinnacle-antfort-ar-us.iam.gserviceaccount.com \
  --role=roles/cloudkms.viewer
```

**3. Get admin credentials.** Registration goes through the Admin API, and an Admin API key from the Claude Console cannot save keys or buckets. Sign in with admin access through the `ant` CLI.

```bash
unset ANTHROPIC_API_KEY
ant auth login --profile admin --admin
export ANTHROPIC_AUTH_TOKEN=$(ant auth print-credentials \
  --profile admin --access-token)
```

**4. Register the key with Anthropic.** In the Python SDK, pass the key's full resource path as `key_name` and `gcp` as the provider type.

```python
import anthropic

client = anthropic.Anthropic()

external_key = client.organization.external_keys.create(
    display_name="efs-google-cloud-us",
    provider_config={
        "type": "gcp",
        "key_name": "projects/KEY_PROJECT_ID/locations/LOCATION/keyRings/KEY_RING/cryptoKeys/KEY",
    },
)

print(external_key.id)
```

Record the printed ID, which begins with `ekey_`. You need it when you tell Anthropic which key each region uses.